Control of DNS is the condition for reaching a private Model Context Protocol (MCP) server by name in self-hosted Claude Managed Agents, because whoever holds the records can send your server to other private addresses. If you hold them and the name resolves within `10.0.0.0/8`, `172.16.0.0/12`, or `192.168.0.0/16`, list it twice and apply the change:

```yaml
mcp:
  allowed_hostnames:
    - mcp.internal.example.com:443
  private_hostnames:
    - mcp.internal.example.com
```

The port may appear in `mcp.allowed_hostnames` but is left off in `mcp.private_hostnames`.